An IT administrator at a school district wants a small internal service that lists the people on the district's Zoom account and looks up one person at a time. The example route `routes/api/users.js`, in the Zoom plugin's Server-to-Server OAuth with Redis pattern from Anthropic's knowledge-work-plugins repository, does both.

It sets `ZOOM_API_BASE` to `https://api.zoom.us/v2`. The handler for `/` calls `/users` to list users, and the handler for `/:userId` calls `/users/{userId}` to get one user. Each returns Zoom's response data as JSON. A failure when listing is handled this way:

```javascript
res.status(error.response?.status || 500).json({
  message: 'Failed to list users',
  error: error.response?.data || error.message
});
```

The status code is that of the upstream response, meaning Zoom's reply, or 500 if there is none. The reply also carries a message and the error data. The single-user handler does the same with the message "Failed to get user".